**Support triage, record review weeks and monthly re-scoring at Impel**

Impel builds vertical AI solutions for automotive dealers and OEMs, including digital voice assistants that field dealership calls. Inside the company, AI adoption begins with a ranked list of its biggest business problems, and agents built on Claude are funded against that list like investments. Anthropic's customer story on Impel describes what this produced for support and account teams.

In support, Impel uses Claude-based triage agents. Each one reads open cases against the customer's account history and drafts resolution notes. Support reps working with these agents handle 20% more cases. The time they reclaim goes to platform migrations and to what Britt DeJohn, Impel's SVP of Operations, calls "plenty of side quests." Before Claude, each quarter brought strategic projects that nobody was free to run.

Account teams saw a gain in volume as well. With Claude drafting the brief for each monthly business review, the team delivered close to 1,000 reviews in a single week, which was a company record. The story credits the drafted briefs with helping reach that number.

The ranking behind these agents changes over time. Impel sorted its agent candidates into six root-cause clusters, ranging from revenue leak & retention risk to talent performance & ramp speed, and scored each cluster on impact and build complexity. Leadership re-scores this portfolio each month against whatever new problems the company is seeing. The team's stated aim is an agent for every job, department, role, and process.